Software for independent funeral homes often has to post notices on newspaper websites by filling in forms. One small vendor ships such an agent to clients who each bring their own cloud account, and its code has grown a tangle of per-client model settings.

A single default can replace most of that tangle. The agent uses the beta browser and computer use SDK toolsets (Python or TypeScript, through the Messages API), and six models are listed on every platform that supports them: Claude Opus 5.5, Claude Opus 5, Claude Opus 4.8, Claude Sonnet 5.5, Claude Sonnet 5 and Claude Haiku 5.5.

Those six appear for the Claude API, both Claude Models on Google Cloud offerings, Amazon Bedrock, Claude Platform on AWS, and Microsoft Foundry whether hosted on Anthropic or on Azure. Any other listed model, such as Claude Sonnet 5.6, is missing from at least one platform.